Mei, a data analyst, has Claude Code write a small PowerShell snippet to tidy up exported spreadsheets. The snippet stores a value under a short, natural-sounding variable name, and Claude Code responds with a message that contains:

```
read-only in PowerShell in any letter case
```

She wonders whether switching the name to capitals or lowercase would get around it. It would not, since the message says that the variable is read-only in PowerShell however the letters are cased. What resolves this Claude Code error is a different name altogether: ask Claude to rename the variable. Mei answers, "That variable is read-only in PowerShell, so rename it to something specific to this script and run it again."